**Troubleshooting: Claude Code telemetry has no `host.name` or `host.id`**

*Symptom:* you set `OTEL_RESOURCE_INCLUDE_HOST=1`, which adds the machine's name and ID to Claude Code's OpenTelemetry resource attributes, but your backend shows neither.

**First, confirm that the variable took effect.**

- *Claude Code is older than v2.1.326.* Update it.
- *The value exists only in project or local settings.* Move it to managed settings, user settings, or your shell. `/status` in a terminal session lists the variables that Claude Code ignored.
- *A managed or user settings file says `0`.* That value holds even against a `1` in the shell or a lower-precedence file. Change it, or contact your administrator for managed settings.
- *The session was already running.* The variable is read once at startup, so open a new session.

**Next, consider what started the session.**

- *Desktop app, local session.* Some shell profile variables carry over, but this one doesn't. Use managed or user settings.
- *Desktop SSH session.* Set it on the remote machine.
- *Cloud session in an Anthropic-hosted environment.* The attributes are never added there.

**Finally, check the export path.**

- *`console` appears in `OTEL_METRICS_EXPORTER`, `OTEL_LOGS_EXPORTER`, or `OTEL_TRACES_EXPORTER`.* One occurrence is enough to lose the attributes. Remove it, and your other exporters receive them.
- *A per-signal endpoint, such as `OTEL_EXPORTER_OTLP_METRICS_ENDPOINT`, isn't a URL.* Replace a bare `10.0.0.1:4317` with `http://10.0.0.1:4317`.
- *The metrics backend doesn't surface resource attributes.* With the `prometheus` exporter, read the `host_name` and `host_id` labels on `target_info`. With other setups, check the resource block of events and traces (beta), or declare the name in `OTEL_RESOURCE_ATTRIBUTES`, which reaches metric datapoints by default.